**Which tools does the idealista integration for Claude expose?**

It provides four tools, which its listing in the Claude marketplace names as follows:

- `get_howto`
- `guide_idealista_assistant`
- `property_detail`
- `search_properties`

The integration connects the idealista property service with Claude so that users can find properties to buy or rent. The listing gives the tools by name only, without parameters or descriptions. What it does describe is the user's side: you ask Claude for a property by voice or text, with a request such as "find a motorcycle garage in Lisbon", and refine the search by stating your specific requirements.